A CTO named Rafael must justify the Claude Code budget to his board. He started a spreadsheet to estimate hours saved and cost per pull request, and he worries that any dashboard figure will rest on assumptions he cannot see. He is the Primary Owner of a Claude Team plan.

The Value tab of Analytics > Claude Code, in usage analytics for Team and Enterprise plans, fits this need. It shows estimated productivity lift, time recovered (annual), cost per commit, cost per PR, cost per session, top spenders, spend concentration, automation leverage, observed metrics and calibrations. Every formula on the Value tab is shown inline, so Rafael can read how each number is calculated. He can also adjust the inputs to match his organization's assumptions. Value sits beside the page's other two tabs, Productivity and Usage.